An IT consultant, Grace, has been hired to bring a client's existing chat history into Zoom Team Chat, including rooms, who belongs to them, the messages and the reactions on them.

The Zoom Team Chat API has a Chat Migration tag for this. Its five POST operations all sit under `/chat/migration/`, according to the `team-chat.md` inventory in the Zoom plugin for Claude:

```
POST /chat/migration/users/{identifier}/channels    MigrateAChatChannel
POST /chat/migration/channels/{channelId}/members   MigrateChannelMembers
POST /chat/migration/messages                       MigrateChatMessages
POST /chat/migration/emoji_reactions                MigrateChatMessageReactions
POST /chat/migration/users/{identifier}/events      Migrate1:1ConversationOrChannelOperations
```

They migrate a chat channel, channel members, chat messages, message reactions, and 1:1 conversation or channel operations. The base URL is `https://api.zoom.us/v2`. The file is meant for endpoint discovery, and it points to the plugin's `../examples/` folder for orchestration patterns and to Zoom's API Hub for exact scopes.